"We already have a key that reads everything, so why can't the budget page load?" The question comes from a developer at a furniture e-commerce shop. She is adding a cost and spending-cap view to an internal Claude Enterprise dashboard, and she reused the security team's key.

That key is an Enterprise Admin API key holding only `read:org_audit`, a read-only scope meant for security audits. Its reach is a fixed list: Admin API user management reads, Compliance API reads, Plugins API `GET` endpoints, Connectors API `GET` endpoints (in beta), and the IP allowlist read endpoint (in beta). Other APIs, such as the Spend Limits API and the analytics APIs, fall outside it.

Her page needs `read:spend_limits` for each member's spend limit and `read:analytics` for cost and usage reports. Neither is a Compliance API scope, so the primary owner has to select them.